Tomasz, a retired schoolteacher, has twice answered research questions through Claude: once in December 2025 and once in April 2026. He wants to read how Anthropic uses his answers, and he assumes that a single page covers both occasions.

Both were sessions of Anthropic Interviewer, the research survey tool on Claude Free, Pro and Max, and Anthropic's Privacy Center explains them in separate articles according to the date a session was completed. One article describes how Anthropic collects and uses responses from sessions completed on or after March 23, 2026, and that is the one for his April session. A different article covers sessions completed in December 2025. To understand both of his interviews, Tomasz should match each completion date to its article and read the two separately.